**What's Skilljar, and why would it affect the dates on my Claude Academy enrollments?**

Skilljar is the former course site for Claude Academy, and members can bring courses over from it. The field it affects is `created_at`, which in an Admin API enrollment is the time the member first enrolled. When an enrollment came from Skilljar, `created_at` holds the date from Skilljar, not the time the course arrived in Claude Academy.

This matters for sorting, because `GET /v1/organizations/academy/enrollments` orders by `created_at` by default, and a Skilljar enrollment sorts by its original date. `updated_at` is different: it is never earlier than when Claude Academy recorded the enrollment. Both times are in UTC.